A farm-equipment dealer created a Slack channel for harvest-season repairs, and the script that configures Claude can't find it. No error appears. The loop simply prints nothing:

```python
client = anthropic.Anthropic()

page = client.beta.organization.claude_tag.slack_channels.list(
    slack_workspace_id="T01ABCD2EFG",
    slack_channel_id="C05HJKL6MNP",
)

for channel in page.data:
    print(channel.id)
```

This Python call belongs to the Claude Tag API, the beta that lets Claude Enterprise organizations manage Claude's Slack settings. When the list is empty, the remedy is to set up the channel, which gives it the `slch_` ID that an update requires.

One check comes earlier for companies on a Slack Enterprise Grid. There, the developer should first look for the channel under the Grid's ID, and set it up only if that search also finds nothing.